**What size and time limits should my proxy allow for file uploads?**

*There's a reverse proxy in front of our self-hosted Claude Managed Agents server. Before we let clients upload through the Files API, how big and how long should I let those requests be?*

Set the proxy to accept request bodies of 500 MB and requests that last 50 minutes on `POST /v1/files`, the upload endpoint. Uploads can be both large and slow, and any proxy in the path has to let them through. Two related settings apply to the same endpoint: buffering should be off, and the idle timeout should be longer than 10 minutes. The Files API is in preview on self-hosted servers, and uploads need the `self-hosted-files-2026-12-09` beta.